**Can I hardcode cache reads at 10% of input price in my cost calculator for all Claude models?**

A single constant would give wrong totals, because the price of a prompt cache read depends on the model. The default rate is 10% of the base input price, and that is what Claude Sonnet 5 charges. Two groups of models are cheaper. Cache reads cost 2.5% of base input on Claude Fable 5.2, Claude Mythos 5.2, Claude Fable 5.1 and Claude Mythos 5.1. They cost 5% on Claude Opus 5.6, Claude Opus 5.5, Claude Sonnet 5.6 and Claude Sonnet 5.5. Store the percentage per model and multiply it by that model's own base input price.